The `/ai-inventory` skill in the ai-governance-legal plugin does not automatically derive an AI system's obligations, and it gives three reasons. Article mapping is complex, and the EU AI Act is phasing in through 2027. Next, in the skill's words, "Confident-and-wrong on a compliance obligation ends up in a board memo." Finally, the inventory is a registry for the lawyer, and the lawyer owns the obligation analysis.